Software that must find out what a given Claude model can do, and what limits apply to it, can request that information programmatically. A tool that works with Claude Sonnet 5.5, for example, could query the model's limits and capabilities instead of hard-coding them. The part of Claude Platform that serves this purpose is the Models API.